`kubectl logs job/mcp-tunnel-setup -n mcp-tunnel` prints the output of the setup component after a Helm install of an MCP tunnel (research preview on Claude Platform) has failed. The setup component is the piece that authenticates to the Tunnels API, and Helm runs it as a pre-install hook Job. That Job is left behind on failure so that it can be inspected.

```bash
kubectl logs job/mcp-tunnel-setup -n mcp-tunnel
```

Helm doesn't manage hook resources, so the Job has to be deleted by hand before another install attempt.